**`context: fork`, `agent` and `allowed-tools` in Claude Code skills**

`context: fork` is a skill frontmatter entry, added in Claude Code 2.1.0, that runs skills and slash commands in a forked sub-agent context:

```yaml
context: fork
```

Two related additions came in the same version. The `agent` field in a skill specifies the agent type used for execution, and the frontmatter `allowed-tools` field accepts YAML-style lists for cleaner skill declarations.